**`created_at` and `accessed_at` rendering in a leaf**

`created_at` and `accessed_at` are the two timestamps in a leaf, the record of one event in the Access Transparency transparency log (beta, Claude Compliance API). Like every string value, `reason_code` included, they are taken byte for byte as served. A timestamp re-derived from another representation must match the served form, RFC 3339 UTC with a `Z` suffix. `created_at` has no fractional digits when its microseconds are zero and exactly six otherwise. `accessed_at` has zero, three, six, or nine fractional digits, the shortest that preserves its nanoseconds exactly.